# How to embed the Zoom Video SDK UI Toolkit in a React component

These steps place Zoom's pre-built video chat UI, the Video SDK UI Toolkit, inside a React web app, following the reference in the partner-built Zoom plugin.

**1. Install the package.** Run `npm install @zoom/videosdk-zoom-ui-toolkit --save`.

**2. Import the toolkit and its stylesheet.** The plugin's reference writes the CSS path under `@zoom/videosdk-ui-toolkit`, as the code below shows.

**3. Give the toolkit a DOM element.** Because `joinSession` expects a container, create a ref with `useRef` and attach it to a div.

**4. Join in an effect and close in its cleanup.** Build a config with `videoSDKJWT`, `sessionName`, `userName`, `sessionPasscode` and `featuresOptions` (the component toggles), then pass it with the container to `joinSession`. The function returned by `useEffect` calls `closeSession` on that container, and the dependency array is `[jwt, sessionName, userName]`.

```jsx
import uitoolkit from "@zoom/videosdk-zoom-ui-toolkit";
import "@zoom/videosdk-ui-toolkit/dist/videosdk-zoom-ui-toolkit.css";
import { useEffect, useRef } from "react";

function VideoSession({ jwt, sessionName, userName }) {
  const containerRef = useRef(null);

  useEffect(() => {
    const config = {
      videoSDKJWT: jwt,
      sessionName,
      userName,
      sessionPasscode: "abc123",
      featuresOptions: {
        video: true,
        audio: true,
        chat: true,
        users: true,
        leave: true,
      },
    };

    if (containerRef.current) {
      uitoolkit.joinSession(containerRef.current, config);
    }

    return () => {
      if (containerRef.current) {
        uitoolkit.closeSession(containerRef.current);
      }
    };
  }, [jwt, sessionName, userName]);

  return <div ref={containerRef} style={{ height: '600px' }} />;
}
```

**5. Listen for session events if the app must react to them.** Both `uitoolkit.onSessionJoined()` and `uitoolkit.onSessionClosed()` accept a callback. The matching calls for unsubscribing are `uitoolkit.offSessionJoined(callback)` and `uitoolkit.offSessionClosed(callback)`.